A video-editing studio's plugin keeps helper programs in `bin/` at the root, has a file called `cuts&trims.md`, and contains both `Read.md` and `read.md` after a merge. Its upload is refused with `400`.

All three break file rules of the Plugins API for Claude Enterprise organizations, which apply when creating a plugin or a version. No file may sit under a top-level `bin/` directory, so the executables must move to another directory. Paths have to be relative, free of `..`, and built only from letters, digits, spaces and `_ . - / ( ) ,`, which excludes the ampersand. Two paths also cannot differ solely in letter case, Unicode normalization, or trailing dots and spaces.

The studio relocates the helpers, renames the file to `cuts-and-trims.md`, and deletes or renames one of the two clashing files before resending.